**Why does `project_number` show up twice? Isn't that redundant?**
*I'm reviewing a colleague's Python for saving Enterprise Frontier Safeguards buckets on Google Cloud.*

The two values answer different questions. With Enterprise Frontier Safeguards (EFS, beta) for Claude models on Google Cloud, buckets can live in the project that calls Claude or in another linked project, so the data controls update asks for each separately:

```python
client = anthropic.Anthropic()

client.beta.organization.providers.google.projects.data_controls.update(
    "123456789012",  # the project that calls Claude
    storage={
        "type": "enabled",
        "buckets": {
            "us": {
                "project_number": "BUCKET_PROJECT_NUMBER",  # holds this bucket
                "bucket_name": "YOUR_BUCKET_US",
            },
        },
    },
)
```

The first argument identifies the calling project. Inside `storage["buckets"]`, each region's entry names the project holding that bucket, copied from Terraform's output along with the bucket name. This example has no encryption key of its own, so the `cmek` settings are left out.